While reviewing a colleague's launcher script, Ngozi spots something that looks like a bug. Most of the links that start coding sessions with Claude pass their instructions under the name `q`, but one passes them as `prompt`. She wonders whether that link drops its text.

It works. The Claude Desktop deep link `claude://code/new`, which opens Claude Code in the desktop app, takes an optional `q` parameter holding the text to prefill in the composer, the input box for the session. On this link, `prompt` is accepted as an alias for `q`, so these two URLs prefill the same text:

```
claude://code/new?q=Fix%20the%20failing%20test
claude://code/new?prompt=Fix%20the%20failing%20test
```

The value has to be URL-encoded, which is why the spaces appear as `%20`, and prompt text passed in `q` is truncated to roughly 14,000 characters. Ngozi can approve the script unchanged or standardize on `q` for consistency.